Research Only mode is one of the two modes of the clinical-trial-protocol-skill in Anthropic's anthropics/life-sciences repository. The user selects it from the main menu and provides information about the intervention, meaning the device or drug under study. The skill then researches similar clinical trials, FDA guidance and regulatory pathways, and delivers a research summary as a formatted .md artifact. Afterward the user can continue to full protocol generation or exit.